# Endpoint Sketch: What an Upload Handler Keeps and What It Returns (Claude Files API, Python SDK)

A recipe-scaling app lets cooks submit a cookbook PDF and then ask Claude many questions about it. Because the same content feeds many requests, the Files API fits: the PDF is created once in storage, and its `file_id` stands in for the content afterward. The file is open to the whole workspace and remains until it is deleted or expires.

With `client` as a Python SDK client, the handler uploads the file:

```python
uploaded = client.files.upload(
    file=("document.pdf", open("/path/to/document.pdf", "rb"), "application/pdf"),
)
file_id = uploaded.id
```

A sample response looks like this, and the API reference explains each field:

```json
{
  "id": "file_011CNha8iCJcU1wXNR6q4V8w",
  "type": "file",
  "filename": "document.pdf",
  "mime_type": "application/pdf",
  "size_bytes": 1024000,
  "created_at": "2025-01-01T00:00:00Z",
  "downloadable": false,
  "expires_at": null
}
```

**Keep on the server.** Save `id` beside the cook's account in your own database, since later API calls pass it as `file_id`. If the app offers a "get my original back" button, save the PDF itself too: `downloadable` is `false` for anything you upload, so the Files API will not return it.

**Return to the browser.** Send your own record key, such as a cookbook number, and look up the `file_id` on each question after checking who is asking. The question endpoint must never take a `file_id` from the client or from any other untrusted source. If it did, one cook could supply the ID of a different cook's upload and read that content.